Which terms apply when a team builds tooling to fetch and answer the Safety Cases that Anthropic sends? The customer's own agreement with Anthropic sets them, and that agreement can be made up of documents such as the Service Specific Terms, the Commercial Terms of Service, and the Internal use only terms. The tooling calls the Safety Cases API, which sits under Enterprise Frontier Safeguards. Enterprise Frontier Safeguards is still in beta and is made available under that agreement.